**Reference card: the `source` object of a cited document in the Claude API**

Citations are a feature of the Claude Messages API that returns the passages supporting each claim in an answer. The material to be cited travels in a `document` content block, and that block's `source` object describes how the content reaches the API. For plain text and PDF documents, `source.type` takes one of four values.

| `source.type` | What it delivers | Other fields |
| --- | --- | --- |
| `"text"` | Plain text written inline | `media_type`, `data` |
| `"base64"` | An encoded PDF placed inline | `media_type`, `data` |
| `"url"` | A PDF at a web address | `url` |
| `"file"` | A file uploaded through the Files API | `file_id` |

The two inline forms share a pattern: `media_type` labels the content and `data` holds it. Text is labeled `text/plain`, and an encoded PDF is labeled `application/pdf`. The other two forms point to content stored elsewhere. In Python they look like this:

```python
inline_text = {"type": "text", "media_type": "text/plain", "data": "Orders ship on Monday."}
inline_pdf = {"type": "base64", "media_type": "application/pdf", "data": pdf_base64}
web_pdf = {"type": "url", "url": pdf_address}
uploaded = {"type": "file", "file_id": file_id}
```

Here `pdf_base64` is the PDF as a base64 string and `pdf_address` is its web address. The documented URL form consists of `type` and `url` alone. The value of `file_id` is the `id` that the Files API returned when the file was uploaded, and the `file` form is identical whether the upload was a PDF or plain text.

Uploads aren't limited to files named `.txt`. A file whose content is already plain text, such as a `.csv` or `.md` file, can be uploaded if it is given an explicit `text/plain` content type.